A retry wrapper in a law firm's onboarding tool resends any request that times out. The developer worries about two cases: a Claude setup being linked twice to one Slack channel, and an alert that fires when an unlink request is resent.

In the Claude Tag API, which is in beta and limited to Claude Enterprise organizations, a Bundle is attached to a given Slack channel or workspace at most once. The record of that attachment is a Bundle target. The two repeats behave differently:

| Repeated request | Response |
| --- | --- |
| Attach again | `200` with the existing Bundle target |
| Detach again | `404` |

Resending an attach therefore creates no duplicate. Resending a detach that already went through returns `404`, which explains the alert, so the wrapper needs to expect that status on a repeated detach.